Which permissions should a developer ask for when requesting a key for a mailing-list generator at an airline? The generator will build one list per Claude Enterprise team, and the developer would like to file the request only once.

The answer is two scopes on one Compliance Access Key, because the Compliance API splits group data between them. Listing groups (`GET /v1/compliance/groups`) and retrieving one with Get Compliance Group require `read:compliance_org_data`. Listing a group's members (`GET /v1/compliance/groups/{group_id}/members`) requires `read:compliance_user_data` instead.

With only the first scope, the generator could read team names but not who is in them. With only the second, it could not list the groups. Creating the key with both scopes lets it walk groups end to end. An Admin API key (`sk-ant-admin01-...`) is no substitute: these endpoints accept only Compliance Access Keys (`sk-ant-api01-...`) and return 403 Forbidden for Admin API keys.